**`EnvironmentWorker`: memory option names by language**

`EnvironmentWorker`, which runs tools for self-hosted Claude Managed Agents (beta), has two options governing memory-store sync.

| SDK | Sync interval | Delete propagation | Set in |
|---|---|---|---|
| Python | `memory_sync_interval` (seconds) | `memory_sync_deletions` | constructor or `client.beta.environments.work.worker()` |
| TypeScript | `memorySyncIntervalMs` (milliseconds) | `memorySyncDeletions` | the options object |
| Go | `MemorySyncInterval` (duration) | `MemorySyncDeletions` | `environments.EnvironmentWorkerOptions` |

The interval limits how often local memory files are reconciled with the store, and delete propagation decides whether a locally removed file is deleted from the store.